A user allows a custom tool call, the Python process sends the answer to the Claude Managed Agents session, and the process then restarts. The new run treats that earlier answer as the decision if it was the first `user.tool_confirmation` processed for the call, and an answer from a different client counts on the same terms. This is the approval rule of the reference custom tool loop. It also lets a script approve its own call once it holds a Claude API access token, an API key or a self-hosted worker's cloud credentials, so scripts must not get them.